**Q: Is there a special error block for telling Claude a tool call failed?**

In the Messages API you use the ordinary `tool_result` block, the same one that carries a successful result. Put the error message in its content and add `is_error: true`. Its `tool_use_id` still holds the id of the call that failed. In Python, with `call` as the failed `tool_use` block and `exc` as the caught exception:

```python
result = {"type": "tool_result", "tool_use_id": call.id}
result["content"] = f"{call.name} failed: {exc}"
result["is_error"] = True
```

Write the message so that it says what went wrong and what Claude should try next. Send it alongside the other results in one user message.